**`allowed_domains` and `blocked_domains` in a multiagent session update**

`allowed_domains` and `blocked_domains` are the domain lists on the web tools of Claude Managed Agents (beta). When you update the tools of a multiagent session, new lists on the web tools of the agent the session runs also apply to every other agent, starting from each agent's next turn. Nothing similar happens for those agents' enabled tools or permission policies, which stay as they are. To change them, update each agent and then start a new session.